**Q: Did T. Rowe Price begin with back-office work when it deployed Claude, like most companies do with AI?**

Not according to Anthropic's Peter Nolan. Nolan, Head of Asset and Wealth Management at Anthropic, drew that contrast when T. Rowe Price and Anthropic announced the expansion of Claude across the firm's investment organization on September 10, 2026. "Most enterprise AI deployments start with the back office. T. Rowe Price started with the people who pick the securities," he said. At that date, the firm's portfolio managers and analysts were working with Claude and Claude Cowork on fundamental research.